# Troubleshooting: Handoffs in a Credit Memo Workflow with Claude for Excel and Claude for Word

**Claude for Excel knows nothing about the ratio analysis I just finished.**
This is expected. Claude for Excel begins a conversation of its own and does not inherit the earlier one you had with Claude in Claude Cowork. Before switching, ask Claude for a one-paragraph brief that contains the cell references and the policy exceptions. Then open the spread (the Excel underwriting workbook) and paste the brief into the Claude for Excel sidebar.

**I have nowhere to paste the brief or draft the memo.**
Check that the add-ins are installed. The credit memo workflow depends on two of them: Claude for Excel for updates to the spread, and Claude for Word for the memo draft.

**Claude flagged a cell and I want to verify it.**
Click the reference in the Claude for Excel sidebar. Selecting `FCCR!D14`, for example, makes Excel jump to cell D14 on the FCCR (fixed charge coverage ratio) sheet. Inspect the formula and its inputs there, and agree to a change only after that check.

**Do I need a second brief for Word?**
No. The two handoffs behave differently:

| Handoff | Does the conversation carry? | What to do |
|---|---|---|
| First conversation to Claude for Excel | No | Paste the brief into the sidebar |
| Claude for Excel to Claude for Word | Yes | Open the memo template and make the request |

Claude for Word already has the ratios that moved and the exceptions you decided to raise. A prompt as short as "draft the credit summary and the exceptions section" works without a fresh explanation of the deal.